**`created_at` and `updated_at` on Claude Academy enrollments**

`created_at` is when the member first enrolled in the Claude Academy course. If the enrollment came from Skilljar, the former course site, it holds the date from Skilljar. `updated_at` is the latest of three moments: when Claude Academy recorded the enrollment, when its status or badge last changed, or when the member moved it to your organization. The Admin API returns both fields in UTC.